Each time a real-estate listings company opens a new regional workspace, an engineer adds it by hand to the monitoring export. A developer wants the provisioning script to do it.

Claude Platform on AWS exposes a telemetry destination's workspace list through three `aws-external-anthropic` IAM actions, all on routes under `/v1/organizations/telemetry_destinations/{id}`:

```text
GET    /workspaces                 ListAccountTelemetryDestinationWorkspaces
POST   /workspaces/{workspace_id}  AddTelemetryDestinationWorkspace
DELETE /workspaces/{workspace_id}  RemoveTelemetryDestinationWorkspace
```

The add and remove actions apply to the workspace named in the route, and only on a destination whose **Workspaces** option is **Selected**. An **All except** list is changed with `UpdateAccountTelemetryDestination` instead. The list action is account-scoped and needs `Resource: "*"`. A policy that denies `aws-external-anthropic:Create*`, `Update*` or `Delete*` still allows adding and removing workspaces. All three actions are CloudTrail Management events, meaning control-plane operations.